**Cleaning up a pile of old custom caps in our Claude Enterprise org. What limit does each person end up with afterward, and is there a gotcha?**

Each member drops back to whatever they inherit from the hierarchy: their group, seat-tier or organization default. That's the result of deleting a per-user override with the Spend Limits API's `DELETE /v1/organizations/spend_limits/{spend_limit_id}`, which needs an Enterprise Admin API key with the `write:spend_limits` scope.

The gotcha is the empty case. If no default exists at any level, the member becomes unlimited. Before a bulk cleanup, check your defaults in claude.ai Organization settings, where they are configured. Afterward, `GET /v1/organizations/spend_limits/effective` shows the limit that applies to each member, with a `null` `amount` meaning unlimited.